**Tracking Claude Science cost per user**

Using the Claude Science plugin in chat or Cowork can produce cost labeled `chat`, `cowork` or `chat_cowork_unified` (Cowork's features inside claude.ai chat) in the legacy Claude Enterprise Get Per-User Cost report. A tally based on the Claude Science label alone may therefore miss plugin usage. In the `product` field of `/v1/organizations/analytics/user_cost_report`, the label for Claude Science itself is `science`.